**Scoping a competitive teardown prompt for Claude**

A competitive teardown prompt in Claude Cowork needs two kinds of scope. First, name the competitors, not the category: two or three named products keep the research targeted and the matrix readable, while "the market" turns into a survey nobody finishes. Second, list the sources to browse. "Product, docs, changelog, pricing page, and recent reviews" makes the teardown cover what competitors ship, what they charge and what customers actually say.